A policy counsel at an insurance company keeps a list of approved AI uses and also follows proposed agency rules whose comment windows she must not miss. Claude for Legal (anthropics/claude-for-legal) has a plugin for each half of her work.

The `ai-governance-legal` plugin adds AI use-case triage against her team's registry, impact assessments across the regimes in scope, vendor AI review, and reg-to-policy gap analysis, which compares regulations against the team's policies.

The `regulatory-legal` plugin adds a regulatory feed watcher, a policy diff, a gaps tracker and an NPRM comment-period tracker, where NPRM means a notice of proposed rulemaking. A new AI tool request goes to the first plugin; a proposed rule's deadline goes to the second. Each plugin's cold-start interview tailors it to her team, and its output is a draft for attorney review.